An on-call engineer is tired of error logs that can't be traced to a request and that are stuffed with whatever the caller sent. She corrects this by hand in every review.

Delba de Oliveira's July 22, 2026 Claude Code article includes an example skill for this, `verify-log-hygiene`, meant for diffs that touch error handling or logging. It tells Claude to check each log call on an error path, report violations and fix them:

```
# .claude/skills/verify-log-hygiene/SKILL.md
---
name: verify-log-hygiene
description: Check that error logs include the request ID and never
  include the request body. Use when the diff touches error handling
  or logging.
allowed-tools: [Read, Edit, Grep]
---
Read the error-handling paths in the current diff.

For each log call on an error path, confirm it includes the request ID
and does not pass the request body, headers, or any user-supplied payload.

Report each violation with file:line, then fix it: add the request ID
where it's missing and strip the payload from the log call.
```

She can save that file in her project at the path shown in its first line.